"Not found" fills the log of a board-game rules helper after its client is pointed at the publisher's own server. Agent sessions work, but the short one-shot call that summarizes a rulebook page fails with `404`, and so do the app's Dreams requests. Both failures are expected on a self-hosted Claude Managed Agents server, and they have different fixes.

The summary call uses the Messages API, which is outside Managed Agents. The server answers requests to any such API with a `404` error, so the app needs a second SDK client that calls the Claude API or the publisher's inference provider. Dreams is a hosted feature that the self-hosted server doesn't offer, so its requests also return `404`. Those calls should be removed from the client.